`claude_meetings_guest_call_limit` is an update type in the Claude Compliance API, listed in the `updates` of a `ClaudeOrganizationSettingsUpdated` activity from `GET /v1/compliance/activities`. It records a change to the most that Claude may do in meetings with other external guests. The value `"answers"` means answer, `"asks_first"` means answer once a member approves it, and `"only_transcribes"` means only transcribe; `"unspecified"` and null are also possible. A null `previous_value` means the setting had not been set for the organization, so the default applied.

```json
{
  "type": "claude_meetings_guest_call_limit",
  "current_value": "asks_first",
  "previous_value": "answers"
}
```